# Questions and Answers: When the scvi-tools Skill Applies

*These answers concern the scvi-tools skill of the Bio-Research plugin in Anthropic's repository anthropics/knowledge-work-plugins.*

**Which model names does the skill's description list as triggers?**
It lists mentions of scVI, scANVI, totalVI, PeakVI, MultiVI, DestVI, veloVI, sysVI and scArches.

**Are there triggers that are not model names?**
Yes. The list also includes variational autoencoder and its abbreviation VAE, along with batch correction, data integration, multi-modal, CITE-seq, multiome, reference mapping and latent space.

**Does the skill cover spatial transcriptomics?**
It does. Its model selection guide assigns spatial data with an scRNA reference to DestVI, which performs cell type deconvolution.

**What about RNA velocity?**
RNA velocity is handled by veloVI, whose primary use case is transcriptional dynamics.

**Which model suits data from different technologies?**
The guide names sysVI for cross-technology data, where it performs system-level batch correction. Data integration and batch correction more generally are the work of scVI and scANVI.

**Which other analyses is the skill meant for?**
It serves ATAC-seq analysis with PeakVI, CITE-seq multi-modal analysis with totalVI, and multiome RNA+ATAC analysis with MultiVI. Label transfer and reference mapping are covered with scANVI and scArches.

**Is the skill limited to the named models?**
No. Its description extends to any deep learning-based single-cell method, and learning latent representations of single-cell data is among the listed occasions for using it.

**Is there ready-made code?**
Seven modular command-line scripts ship in `scripts/`: `prepare_data.py`, `train_model.py`, `cluster_embed.py`, `differential_expression.py`, `transfer_labels.py`, `integrate_datasets.py` and `validate_adata.py`. Among them, `train_model.py` trains any scvi-tools model.